A graduate student writing about open-source governance wants to cite the document in which the Model Context Protocol (MCP) project set out how contributors gain responsibility. She needs its number, authors and date, and she wonders whether it still describes today's rules.

The document to cite is SEP-2148, titled "MCP Contributor Ladder". It is a SEP of type Process, created on 2026-01-15 and submitted as PR #2148 in the `modelcontextprotocol/modelcontextprotocol` repository. David Soria Parra and Sarah Novotny are its authors, and David Soria Parra is also its sponsor.

Its status is Final, which means it is preserved as a historical record of the design as accepted. Changes made to the protocol after finalization do not appear in it. She can quote it for what was accepted, but for authoritative requirements she should check the current specification and its changelog.